# Decision guide: is Claude Code asking for a sign-in, a new session, or neither?

Four Claude Code messages block an action for reasons connected with accounts and organizations. Each has its own cause, so identify the cause before you change anything.

| Message | What stands in the way | What to do |
| :- | :- | :- |
| `--desktop requires signing in with a Claude account` | No Claude account sign-in | Sign in with a Claude account |
| `this computer's history stays with an organization's sign-in` | A Claude Enterprise organization's policy | Unset other settings, then sign in to that organization |
| `/plan didn't start. Type it yourself in a session that only your account can send to` | The cloud session you are in | Start a new session |
| `/feedback is disabled by your organization's policy` | Organization policy | The policy has turned the command off |

**If you launched with `--desktop`,** the requirement is a Claude account sign-in, and the flag won't work without it.

**If the message concerns this computer's history,** begin by removing any other credential or cloud provider setting, and any gateway setting. After that, sign in to the specific Claude Enterprise organization whose policy triggered the message.

**If `/plan` failed in a cloud session,** go to https://claude.ai/code, create a new session, and type `/plan` there yourself.

**If a command is reported as disabled,** your organization's policy is responsible. The same wording can appear for three commands: `/feedback`, `/bug` and `/share`.

The top two rows end in a sign-in, but only the history message requires you to clear other settings first and to use one particular organization.